A biotech budget holder doubts that one GPU for one day could yield worthwhile binder designs and asks what evidence exists.

The Binder Gauntlet guide in Anthropic's `anthropics/life-sciences` repository points to Anthropic's September 2026 research post on biomolecular modeling, which it says tested this setup. A single Claude model, whose version the guide does not name, worked with no sub-agents. It had one NVIDIA H200, 24 hours of wall time, accelerated tool builds, a prompt of about 1,100 words and a reference sheet for the installed tools. According to the guide, the post reports in silico binding scores comparable to those of an earlier campaign, which could use sub-agents and about 100 times as many GPU hours. The guide adds a limit that the budget holder should weigh: "These are predictor scores, not laboratory results."